Every data element that a Data and Safety Monitoring Board (DSMB) must assess gets clearly defined at its organizational meeting, the same occasion on which its charter is written and reviewed. The board then works under that approved charter and reports its input to whichever recipient the protocol names: the study sponsor, National Institutes of Health staff, or another party. This sequence is the example text for Safety Oversight, Section 10.1.6 of FDA-Clinical-Protocol-Template.md in the clinical-trial-protocol skill of Anthropic's anthropics/healthcare repository.